Beta features of the Claude API are generally not covered under the Business Associate Agreement (BAA) that supports HIPAA readiness. The exception is a beta feature explicitly listed as eligible in Anthropic's feature eligibility table, which shows which API features each data handling arrangement covers. A separate exclusion concerns flagged content and legal holds, which also fall outside what HIPAA readiness covers.